# Decision guide: credentials, workspaces and providers in the Anthropic Python SDK

Find the situation that matches your deployment to learn which release of the Anthropic Python SDK introduced the relevant client feature.

**You want to authenticate through Workload Identity Federation, interactive OAuth or auth profiles.** All three were added to the client in version 0.98.0 on 2026-05-04. That release also made it possible to set headers through environment variables.

**Your federated login has to target a particular workspace.** Version 0.98.0 is not enough. Targeting a workspace for the OIDC federation token exchange came one day later, in 0.99.0 (2026-05-05).

**You need to read the workspace ID from a response.** Helpers that access the workspace ID in response headers were added in version 0.123.0 on 2026-08-18.

**You use Claude Platform on AWS.** Choose the AWS client, which version 0.101.0 added on 2026-05-11.

**You want a fallback when a request is refused.** The choice depends on your API provider. Version 0.108.0 (2026-06-09) added support for server-side fallbacks on refusal. If your provider does not support server-side fallbacks, use the client-side fallbacks middleware that the same release added for that case.

**You need token budgets, user profiles or cache diagnostics.** Token budgets and `user_profiles` date from version 0.96.0 (2026-04-16). Support for cache diagnostics entered as a beta in 0.102.0 (2026-05-13).

When several situations apply, take the highest version among them. A service on Claude Platform on AWS that also reads workspace IDs through the header helpers needs 0.123.0, since that is later than 0.101.0.